Thousands of maintenance logs sit in a wind farm operator's archive, and an analyst wants Claude to find out why gearbox failures rose. In early runs it settled on the first plausible cause and read everything afterward in that light.

For complex research, Anthropic suggests prompting Claude to follow a structured approach:

```text
Search for this information in a structured way. As you gather data, develop several
competing hypotheses. Track your confidence levels in your progress notes to improve
calibration. Regularly self-critique your approach and plan. Update a hypothesis tree or
research notes file to persist information and provide transparency. Break down this
complex research task systematically.
```

The prompt asks for several rival explanations, recorded confidence levels, and regular self-critique. The notes file preserves findings and lets the analyst see the reasoning. This structure helps Claude move through a large corpus methodically and critique its findings iteratively.